**Audience types in a contact-actions run**

A run of the Common Room contact-actions skill accepts exactly one kind of audience. The first kind is 1–50 named contacts, whose IDs come from commonroom_list_objects; a person not yet in Common Room must first be saved with commonroom_create_object. The second is a segment, filter or signal of up to 1,000 contacts, built as a contact filter with field names and values checked through commonroom_get_catalog and never guessed. Champions who changed jobs come from the moves the seller approved in the watchlist skill and are passed as named contacts.